Claude on Google Cloud, the offering for running Anthropic's Claude models on Google Cloud, provides two features aimed at performance and efficiency: dedicated capacity and prompt caching. Anthropic says these features let teams control costs and maximize reliability. The stated goal is that production workloads "run fast and stay predictable." Anthropic lists both under the heading "Optimize performance and efficiency."